Coming from the Messages API, a Java developer building a ferry-schedule assistant is used to sending the model name, instructions and tool list with every call. She drafts her Claude Managed Agents (beta) code the same way, trying to hand those values to each new run. Managed Agents, Anthropic's hosted surface for stateful agents, arranges things differently.

`model`, `system`, and `tools` live on the agent, the persistent configuration, and never on the session. The mandatory flow is Agent (once) → Session (every run). She creates the ferry agent a single time with its `model`, `system`, and `tools`, keeps its ID, and has every run start a session that references the agent by that ID. In Claude Code, `/claude-api managed-agents-onboard` covers this flow and emits runnable code for her language.